**Q: If an agent rewrites its instructions based on human comments, what stops a bad comment from making it worse? How does Warp handle that?**

The Warp team says to assume that feedback will sometimes be wrong, and not to let a self-improving agent accept it blindly. It recommends three safeguards. Give the agent enough context to sanity-check the feedback it receives. Filter whose input counts. Keep a human in the loop at either the filtering stage or the final-review stage. Warp's issue triage loop shows the final-review option: the improver agent's proposed edit to the triage skill file arrives as a PR, and a person reviews, approves and merges it.